**Q: I keep seeing "identifier 'X' is undefined" and "unknown override specifier" when compiling against the Zoom Windows SDK. My guess is both come down to includes rather than my own logic. Is that right?**

A: That guess matches the Zoom plugin's build-errors guide in Anthropic's knowledge-work-plugins repository. For "identifier 'X' is undefined", the guide points to a missing include for the header that defines `X`, or to a wrong include order in which an SDK header comes before `<cstdint>`. For "unknown override specifier", it explains that a type used in the method signature is undefined, which usually means a missing include or a wrong include order. A case from the guide is `'GetAudioJoinType': unknown override specifier`, which appears when `meeting_participants_ctrl_interface.h` is included before `meeting_audio_interface.h`, where `AudioType` is defined.